Your busiest minute, not your whole day, is what Anthropic asks about when a Claude Platform on AWS organization requests higher rate limits. Suppose that minute involves 500,000 input tokens, 300,000 of them read from the cache. You would report 200,000, because cached reads don't count toward input-token limits for most models (cache-aware ITPM). That figure goes in **Input** and the output peak in **Output**, and both apply to every model selected in **Which models?**. The two boxes sit under **Peak tokens per minute** on the **Request higher limits** form.